A developer building a photo-archive assistant sends her first request and gets back a block named `left_click` with `"coordinate": [512, 742]`. Nothing moves on her virtual machine, and no second response arrives.

Two pieces of a computer use environment are missing. With the computer use tool (`computer_toolset_20260801`), Claude issues abstract requests, and software on the developer's side acts on them.

The first piece is the tool implementations: integration code that translates a request such as "move mouse" or "take screenshot" into an actual operation in the virtual environment. Here, that code would click at the given coordinate.

The second is the agent loop, the program that handles communication between Claude and the environment. It sends Claude's actions to the environment and returns the results, such as screenshots and command outputs, to Claude as `tool_result` blocks in the next API request.